A researcher who has validated a vulnerability in Anthropic's plugins for @claude, such as the Asana, BigQuery or Datadog plugins, is asked to report it through a submission form on HackerOne, the platform where Anthropic manages its security program. That request comes from the SECURITY.md file of anthropics/claude-tag-plugins, the Anthropic-maintained GitHub repository that holds those plugins.